`forceLoginOrgUUID` is a Claude Code managed setting that takes your organization ID. It is one of the keys recommended for Claude Enterprise organizations using the HIPAA configuration. With it set, Claude Code exits at startup when the claude.ai sign-in belongs to another organization.

```json
{
  "forceLoginOrgUUID": "xxxxxxxx-xxxx-xxxx-xxxx-xxxxxxxxxxxx"
}
```

An Owner can copy the ID from claude.ai admin settings at claude.ai/admin-settings/organization. Check the value before deploying it. If it doesn't match your organization ID, Claude Code exits at startup for every developer who signs in with a claude.ai account.